**How can I find stale or never-expiring keys across our organization?**

*I've run key audits on other platforms. What fields does the Claude Admin API give me for one?*

List the active keys and check `created_at` for age and `expires_at` for a missing expiry. Each key also has `name`, `partial_key_hint`, and `scope`; when `key.scope.type == "workspace"`, `key.scope.workspace_id` says where it belongs. In the Python SDK (`anthropic>=1.1.0`, beta):

```python
from datetime import UTC, datetime

MAX_KEY_AGE_DAYS = 90
now = datetime.now(UTC)
flagged = []
for key in client.beta.organization.api_keys.list(status="active", limit=1000):
    age = (now - key.created_at).days
    if age > MAX_KEY_AGE_DAYS or key.expires_at is None:
        flagged.append(key)
```

The 90-day threshold is the value in the Claude Cookbook example. Review the flagged keys before acting, since the no-expiry check also catches keys serving production traffic.